**Q: What counts as a "learning" for `/revise-claude-md`?**

The reflect step answers this. It is the first step of the `/revise-claude-md` command in the claude-md-management plugin, from Anthropic's claude-plugins-official repository, and it poses one question: "What context was missing that would have helped Claude work more effectively?" The command lists five areas for Claude to examine:

- Bash commands that were used or discovered
- Code style patterns followed
- Testing approaches that worked
- Environment or configuration quirks
- Warnings or gotchas encountered

What Claude identifies here feeds the later steps, in which it drafts additions to CLAUDE.md, the project memory file, and shows them to the user for approval.